**Answering Claude's permission requests from the keyboard**

A translator who rarely touches her mouse had a habit of pressing Cmd+Enter twice whenever Claude asked permission to use a tool, because one press often wasn't enough. She also noticed that typing a number sometimes didn't answer the request.

These requests are approval cards, and Claude Desktop v18.19841.1 (2026-12-01) changed their shortcuts. A shortcut such as Cmd+Enter on macOS, or Ctrl+Enter on Windows and Linux, usually no longer needed a second press. From an empty message box, that shortcut allowed the request and Esc denied it.

Number keys became narrower: they answered a tool's approval card only while the card had keyboard focus. With the cursor in an empty message box on her Mac, the translator could press Cmd+Enter once to allow or Esc to deny.